**I assumed a flagged message in Anthropic's Compliance review API is always tied to a human user. Is that right?**

No. In Anthropic's beta Compliance review API, the type that says who a message is attributed to is `BetaComplianceReviewActor`, and a user is only one of its four variants. The full set is `BetaComplianceReviewUserActor`, `BetaComplianceReviewAPIActor`, `BetaComplianceReviewServiceAccountActor` and `BetaComplianceReviewFederatedActor`. Code that reads attribution from a review item, meaning a message Anthropic flagged for your organization to review, should therefore be ready for an API actor, a service account actor or a federated actor as well as a user actor.